**Q: `medium` seems like a sensible compromise for our research pipeline on Claude Fable 5.2. Does the data back that up?**

On DeepResearch Bench II it doesn't. Claude Fable 5.2's rubric score was 54.5% at `low` effort ($1.49 USD per task), 55.0% at `medium` ($2.16), and 57.7% at `high` ($4.82), its default on the Messages API. The `medium` score was not measurably above `low`, even though it cost more. Claude Fable 5.1 showed a similar shape: 60.5% at both `low` and `medium`, then 63.0% at `high`.

Don't generalize from this to all research work. Claude Opus 5.5 scored 13.3 points lower at `low` than at `medium` on DRACO, a different benchmark. The effect of effort varies, so measure the model you ship.